**One question, one result, no session to maintain**

Some tasks need a single answer and no ongoing conversation. On TypeScript Agent SDK 0.2.x, the V2 session API covered that case with a function that takes the prompt and a `model` option and can simply be awaited for an `SDKResultMessage`. That function is `unstable_v2_prompt`:

```typescript
import { unstable_v2_prompt } from "@anthropic-ai/claude-agent-sdk";

const result = await unstable_v2_prompt("What is 2 + 2?", {
  model: "claude-opus-4-7"
});
if (result.subtype === "success") {
  console.log(result.result);
}
```

Version 0.3.142 of the SDK removed it, so code on that release or later uses `query()` instead.